**Inventory: what is still stored after a dream ends**

When a dream in Claude Managed Agents (research preview) reaches `completed`, `failed` or `canceled`, several resources remain. A dream is the job that reorganizes an agent's memory store using past session transcripts.

| Resource | State afterward |
| --- | --- |
| Input sessions | Unchanged; transcripts persist until the developer deletes them |
| Input memory store | Never modified or deleted by the dream |
| Pipeline session (`session_id`) | Archived rather than deleted, with its transcript available |
| Output memory store | Full on `completed`; partial on `failed` or `canceled` |
| The dream | Readable by ID, even after it is archived |

Transcripts persist because sessions are stateful resources. Deleting them is an explicit step, and timing matters: removing an input session while the dream is `pending` or `running` makes the dream fail with `input_session_unavailable`.

The dream resource is also where the bill can be checked. Its `usage` field (`Usage` in C# and Go) holds the exact token totals, charged at standard API token rates. In the Python SDK:

```python
dream = client.beta.dreams.retrieve(dream.id)
print(dream.usage.input_tokens)
```

Two eligibility statuses accompany this inventory. Zero data retention (ZDR) is unavailable for dreams, so a workload that requires ZDR cannot run them, unless it is self-hosted Managed Agents under Legacy ZDR. HIPAA eligibility is absent as well, and it is absent for every Managed Agents sub-feature, dreams among them. Both statuses apply to `/v1/agents`, `/v1/sessions` and `/v1/environments`.